`environments.create()` followed by `agents.create()` is the SDK fallback to the `ant` CLI's `ant apply` for setting up Claude Managed Agents. The two calls run once, and their IDs are saved. Putting `agents.create()` in the same unguarded block as `sessions.create()` makes a new agent on every run, the #1 Managed Agents anti-pattern. A single Python script guards creation like this:

```python
import os

if not os.getenv("AGENT_ID"):
    # ONE-TIME SETUP - run once, save the IDs
    # environments.create() -> agents.create()
    ...
```